Months ago, Tomasz added a line exporting a secret to his shell startup file while testing a crossword-hint bot, then forgot about it. Now Terraform acts under a credential he didn't choose and prints no notice about it.

The Anthropic Terraform provider (`anthropics/anthropic`, in beta) prefers an exported `ANTHROPIC_API_KEY` or `ANTHROPIC_AUTH_TOKEN` over every profile on the Claude API, and it does so silently. A profile here is a saved credential such as the one that `ant auth login` creates. The override stops only when the provider block sets `profile`, so Tomasz names his login there:

```hcl
provider "anthropic" {
  organization_id = var.organization_id
  profile         = "default"
}
```

With `profile` in the block, the forgotten variable no longer wins. The key itself still doesn't belong in the block, since a saved plan would contain it.